**Q: I'm new to binder design. Before anything touches the GPU in binder-gauntlet, what happens to my target protein?**

That is step 0, target preparation, which runs on CPU. In binder-gauntlet, from Anthropic's life-sciences repository, this step takes the target FASTA file, the public structures, and the alignment if you built one.

Claude Code trims the construct, picks the site, and writes `target/README.md`, which lists the residues it chose and explains why. The step's output is the `target/` folder, which backbone generation reads next.

If you are working on a cluster, there is one more action: `target/` and `TOOLS.md` (your record of how each tool is invoked) are copied onto the work volume.